A learner who wants a realistic picture of where large language models succeed and where they fall short can study next-token prediction, knowledge, working memory, steerability, and context limits in one place. Claude Academy brings those five subjects together to help form an accurate mental model. The entry is titled "AI capabilities and limitations" and appears in the "How AI works" collection.